**Q: I updated Claude Desktop on 3P and expected my old scheduled tasks to flip to Auto. They're still in Manual. Did the update fail?**

That is the expected behavior. An update doesn't change the permission mode of a scheduled task that already exists. Before version 19.56994.0 of Claude Desktop on third-party (3P), every new scheduled task in the Claude tab starts in **Manual**, so a task created in **Manual** back then isn't moved to **Auto** by updating.

Picking a mode in a session has no effect on new tasks either, because a new scheduled task doesn't take the mode that you last picked for a session. From 19.56994.0 on, the starting mode depends on the `autoModeEnabled` key. Where that key is `true`, you can edit the task and choose **Auto** under **Permissions**, provided the model supports it.